At an architecture practice, operations lead Helen wonders why a colleague can change certain settings in Claude while she cannot. She has been relying on a spreadsheet of who can do what, copied down months ago.

The explanation is roles. Every member of a Claude Enterprise organization holds a role, and roles gate every action in organization settings. A member has either one of the four built-in roles (Primary Owner, Owner, Admin, User) or a custom role that the organization defines itself.

Helen should first find out which role she holds and which her colleague holds. Her spreadsheet may be out of date, because the exact capabilities of each built-in role shift as the product evolves. The Roles and permissions help article carries the current capability matrix, so that is where she can check what each built-in role permits.